When a self-hosted Claude Managed Agents server asks your HTTP callback for an assertion (the signed statement that it later exchanges for a short-lived gateway token), it can prove its identity with a client certificate or with a bearer token kept in a file. A certificate calls for `type: mtls` plus `cert_file` and `key_file`. A token file calls for `type: bearer_file` plus `token_file`. Either choice goes in `assertion.auth` under the `oauth_exchange` supplier. This excerpt picks the token file:

```yaml
inference:
  credentials:
    supplier: oauth_exchange
    assertion:
      url: "https://app.example.com/assertion"
      auth: { type: bearer_file, token_file: /etc/callback/token }
```